The three approaches to tool use on Claude Platform are user-defined client tools, Anthropic-schema client tools and server-executed tools. What separates them is who runs the operation once Claude asks for it. With user-defined client tools, the developer writes the schema and executes the call. With Anthropic-schema client tools such as `bash` or `text_editor`, Anthropic publishes the schema, but execution still falls to the developer's application. With server-executed tools such as `web_search`, Anthropic runs the code and the developer reads the results.